**Claude Opus 5 as the next model in a Claude Fable 5.2 conversation**

Claude Opus 5 can't read thinking blocks written by Claude Fable 5.2. When a router or fallback hands a conversation from `claude-fable-5-2` to `claude-opus-5`, the API drops those blocks before the model receives them. The request still succeeds, and the dropped blocks aren't billed. Design the router on the expectation that the turns after the switch run without the reasoning Claude Fable 5.2 produced earlier.